A gym owner looks at a membership chart in a generated deck and sees no heading, no numbers on the bars and colors that look years old.

That is the starting state, according to the `pptx` skill in Anthropic's anthropics/skills repository: default charts from the `pptxgenjs` library render bare, with no title, no data labels and a dated palette. The skill lists the chart options that fix it. `showTitle` together with `title` adds the heading. `showValue: true` with `dataLabelPosition` adds the numbers. `chartColors: [...]` takes colors from the deck's palette. The frame around the data is then quieted with `catAxisLabelColor` and `valAxisLabelColor`, `valGridLine: { color, size }` and `catGridLine: { style: "none" }`. For a single series, such as monthly members, `showLegend: false` removes the legend.